**`user.tool_confirmation` field names by SDK language**

`user.tool_confirmation` gives a Claude Managed Agents (beta) session your decision on a tool call. It carries the tool call's event ID in `tool_use_id` and either `"allow"` or `"deny"` in `result`. Java spells the ID field `toolUseId`, PHP spells it `toolUseID`, and C# and Go use `ToolUseID` together with `Result`. This Python call rejects the tool call in `event`:

```python
client.beta.sessions.events.send(
    session.id,
    events=[
        {
            "type": "user.tool_confirmation",
            "tool_use_id": event.id,
            "result": "deny",
        },
    ],
)
```